**Adding a target to a Claude Tag bundle: what's the Python method, the endpoint and the return type?**

The method in the Anthropic Python SDK is `client.beta.organization.claude_tag.bundles.targets.create(bundle_id, **params)`, and it's part of the beta namespace. Give it the ID of the bundle as the first argument and the request parameters as keyword arguments:

```python
target = client.beta.organization.claude_tag.bundles.targets.create(bundle_id, **params)
```

The endpoint is POST /v1/organizations/claude_tag/bundles/{bundle_id}/targets, with your bundle's ID filling the `{bundle_id}` segment. The value assigned to `target` is a `BetaClaudeTagBundleTarget`.